**Why a telemetry destination's workspace page can be empty**

An empty page from the Claude API request `GET /v1/organizations/telemetry_destinations/{destination_id}/workspaces` is the expected result for one kind of telemetry destination. Check the destination's `workspaces.type`: if it is `all`, no workspace list exists for that destination, so there are no entries to put in the response's `data` array. The endpoint that behaves this way is List Telemetry Destination Workspaces.